**Q: So if I have a safety concern on a Lyft ride, am I stuck talking to the bot the whole way through?**

No. Lyft's support system, which uses an AI assistant powered by Claude, routes customers to human agents when a case requires human judgment. Anthropic's case study on Lyft names three kinds of cases: safety concerns, complex disputes and situations needing empathy. The handoff includes context. The human agent receives an AI-generated summary of the conversation so far, which helps the agent understand the issue faster. This division lets Lyft's agents concentrate on complex issues that require human care.